On a shared build host, a release-notes generator runs jobs for individual software studios, each paying for its own Claude usage. Other teams set environment variables on that host, so a company key could appear at any time.

The studios are linked through Linked billing, in the Claude Platform OAuth beta, and each job uses a studio's access token. Since some clients send `ANTHROPIC_API_KEY` in place of that token, every request from such a process should carry a three-part guard:

- the `anthropic-user-profile-id` header, which names the customer
- `billing_policy` with `bill_to: "user_profile"`
- the beta header `user-profiles-billing-2026-10-01`

If the key then goes out, the request either fails or bills the studio that the header names. The profile header isn't enough by itself: without `bill_to: "user_profile"`, Anthropic bills such a request to the developer.